`ANTHROPIC_BEDROCK_BASE_URL` is one place where a corporate launcher on an SSH host could point Claude Code's requests at a proxy or gateway. Doing so breaks Claude Desktop's `/resume` on Amazon Bedrock: the resumed session doesn't start. A launcher used for resuming host-saved sessions must send requests straight to Amazon Bedrock, and the same outcome follows however the launcher points them at a proxy or gateway.